**Why the Postgres session store tests get skipped**

The S3 and Redis reference adapters in the Claude Agent SDK for Python can be unit-tested in-process with `moto` and `fakeredis`. No comparable mock exists for Postgres, so the tests of the example adapter `PostgresSessionStore` need a real server and run only in live mode. A test run that reports them as skipped may simply lack the connection setting: they skip on their own until the environment variable `SESSION_STORE_POSTGRES_URL` has a value.